A reply that describes a task does not always carry `resultType: "task"`. In the Model Context Protocol Tasks Extension proposal SEP-2663 (2026-04-27), that value marks `CreateTaskResult`, which a server returns in place of a request's standard result. Replies to `tasks/get` and `tasks/update` are the standard results of those methods, so both MUST set `resultType` to `"complete"`. The types involved are `UpdateTaskResult` for updates and, for polling, `GetTaskResult`:

```typescript
type GetTaskResult = Result & DetailedTask;
```

`DetailedTask` is the union of the working, input-required, completed, failed and cancelled task shapes. Later protocol changes appear in the current specification, not in this finalized proposal.